entity-org-chart, a skill in the Juniper Square plugin for Claude, builds an investment-entity org chart for a Juniper Square workspace. The chart is made of boxes and lines, shows ownership on every link, and is published as a Claude artifact. As an alternative output, the skill can build a roll-up table of every position a fund owns.